Growth of 8-12% for a conservative case, 12-16% for the most likely case and 16-20% for an optimistic case: these are example ranges for the Bear, Base and Bull scenarios in a discounted cash flow model. Across the forecast, growth is meant to taper, running higher in the first two years where near-term visibility exists, easing toward the industry average in years 3-4, and nearing the terminal rate in year 5 and after. Both the scenarios and the tapering come from the revenue projection step of the dcf-model skill in the model-builder plugin of anthropics/financial-services.